An operations director at a logistics firm has been asked to roll out a new AI tool to several hundred office staff. She worries that the plan has to turn everyone into a power user at once, and she wants a way to describe progress in stages. Anthropic's guide "Deploying Claude across your organization" offers a maturity model that treats adoption of Claude Cowork as a ladder with five levels, numbered Level 0 through Level 4. They run from chat Q&A (Level 0) to building something (Level 1), turning a task into a skill (Level 2), bundling and scheduling skills (Level 3), and creating a plugin for every department (Level 4). Each rung builds on the one below it, and the guide says nobody is expected to jump straight to the top. She can place each team on a rung and plan its next step from there.